An aquarium shop's assistant has read the water pH from a tank probe, and the developer now has to send the number back. Claude's reply also held a web search that hasn't run, so it is unclear whether that call needs an answer too.

It doesn't. In the Claude Messages API, a mixed `tool_use` response pairs client tool calls, which the app runs, with a waiting server tool. The follow-up request keeps the earlier messages, adds the response's `content` unchanged as an `assistant` message, and ends with a user message of `tool_result` blocks. Each client `tool_use` block gets one result, and the waiting server call gets none:

```json
{
  "role": "user",
  "content": [
    {"type": "tool_result", "tool_use_id": "toolu_...", "content": "pH 6.8"}
  ]
}
```

No text may come before or after those blocks, and the `tools` array stays the same. Requests that enable Resumable Messages (beta) use that feature's steps instead.